The Claude Tag API manages Claude Tag settings in Slack for Claude Enterprise organizations. It has been in beta since October 23, 2026, with the `experimental-claude-tag-2026-10-21` beta header. Its endpoints, under `/v1/organizations/claude_tag/`, do three things. They read and change Claude Tag settings on Slack channels and Slack workspaces, they show which settings apply in a channel and where each one comes from, and they attach Access bundles.